Confirmation that a workspace came off a telemetry destination's list arrives as a 200 response from the Claude API after `DELETE /v1/organizations/telemetry_destinations/{destination_id}/workspaces/{workspace_id}`. The body reports the removed workspace in `workspace_id` (`wrkspc_...`), reports the destination in `telemetry_destination_id` (`tdst_...`), and sets `type` to `"telemetry_destination_workspace_deleted"`. Note that the destination's response field is named `telemetry_destination_id`, while the path parameter is `destination_id`. This confirmation object is called `DeletedTelemetryDestinationWorkspace`.